**Did I misspell `block_binding`? The API calls it an extra input**

*I sent `thinking.block_binding.prefix_mismatch_behavior` to Claude Sonnet 5.6 on Bedrock and got a 400 ending `block_binding: Extra inputs are not permitted`. I've checked the nesting three times.*

That ending points to a missing beta header, not a typo. The field, which controls what happens when a thinking block no longer matches the conversation history, is accepted only under the beta `thinking-binding-controls-2026-08-01`. Without that header, the field produces exactly the 400 you saw.

Bedrock offers the beta, so enable it on your request and resend. It is also available on the Claude API, Claude Platform on AWS and Vertex. On Foundry it is unconfirmed, so if you deploy there too, plan on stripping the rejected thinking blocks as your recovery.